A choir director rehearses over video and wants singers recorded individually. The developer of her rehearsal app needs to show when a singer is asked to agree, and whether the answer was yes or no.

For individual recording consent, the Zoom Video SDK for Web fires `individual-recording-change`. Its `state` can be a `RecordingStatus` (`Recording`, `Paused` or `Stopped`) or one of three consent values: `'Ask'`, `'Accept'` or `'Decline'`. The `userId` field is optional, so the handler has to allow for its absence.

```typescript
client.on('individual-recording-change', (payload: {
  state: RecordingStatus | 'Ask' | 'Accept' | 'Decline';
  userId?: number;
}) => {
  if (payload.state === 'Decline') {
    console.log('Declined', payload.userId);
  }
});
```

A separate event, `recording-change`, reports the cloud recording state. Both are described in the partner-built Zoom plugin for Claude.